A solutions architect at a logistics firm has been asked to stand up a conference demo in her company's own cloud account, and she wants a list of what went wrong for the people who tried before her. For the Long-Horizon Coding Agent, a system that builds full-stack applications from GitHub issues, that list is LEARNINGS.md in the GitHub repository anthropics/riv2025-long-horizon-coding-agent-demo. It records the issues and lessons from deploying the project from scratch to a new AWS account and GitHub repository, and it is meant as a checklist when forking for a new deployment. Account numbers, resource IDs and repo names appear as placeholders such as `<ACCOUNT_ID>`, `<REGION>` and `<GH_OWNER>/<GH_REPO>`, which she replaces with her own values. The repository was built for the AWS re:Invent 2025 demo and is archived and no longer maintained, so no fixes or security patches will follow.